**I can never remember which number goes with which model family. For upgrade purposes, is it Haiku 5.6? Opus 5.5? Someone please lay it out.**

Neither of those matches. The Claude Platform migration guides target three version numbers across five models:

- **5.2:** Claude Fable and Claude Mythos
- **5.5:** Claude Haiku
- **5.6:** Claude Opus and Claude Sonnet

Written in full, the targets are Claude Fable 5.2, Claude Mythos 5.2, Claude Haiku 5.5, Claude Opus 5.6 and Claude Sonnet 5.6. You swapped the numbers in your two guesses: Haiku is the only family at 5.5, and Opus shares 5.6 with Sonnet. Each guide's title includes the version, as in "Claude Haiku 5.5 migration guide", so the titles double as a check.